**Broken arguments: report them or drop the call?**

A `make_file` call streamed from the Claude API can end with arguments that will not parse, because `eager_input_streaming` (fine-grained tool streaming) skips server-side JSON validation. Writing the file is impossible, and the right response depends on the kind of call. For a strict tool call whose content block never closed, the next request omits the call. For other calls with invalid or incomplete JSON, Claude needs to learn that the attempt failed, so the application answers with a `tool_result` content block whose `is_error` field is `true`.